**Direct MCP connections compared with an MCP gateway**

An agent reaches company systems through MCP servers. Anthropic's article "Don't let infrastructure slow down your agent build" (December 14, 2026) illustrates the choice of how to connect them with a hypothetical invoice agent that calls three servers: Purchasing (purchase orders and goods receipts), Invoices (invoice lines and payment status) and Supplier master (supplier details and contract terms).

| Question | Direct connections | MCP gateway |
|---|---|---|
| What does the agent connect to? | A separate integration per system, each with its own approval | One authenticated endpoint, reached at one URL |
| How are credentials arranged? | Each server needs its own | One separate credential per environment |
| Where are review and logging handled? | Each server has its own security review and audit log | The gateway checks identity, authorizes each tool and logs every call |
| How does the agent move from eval data to live data? | Every connection is reconfigured separately, since no single place controls reachable data | The gateway picks the snapshot or production route from the credential |

The article advises keeping each credential in the company's secrets vault. The runtime fetches it at start, and it is never written into the agent's code or config.

A gateway's value extends past one agent, the article says, because the same gateway can serve every AI tool in the company, such as Claude.ai. Since all tool calls pass through it, each call and its response can be recorded there and added to logs and transcripts. Its role has a limit: the gateway routes calls, while the tools behind it decide how well the agent works. Anthropic points to "Writing effective tools for agents" for that topic.